Rewinding, which in Claude Code means jumping back to a previous message with a double-tap of Esc or `/rewind`, is often a better approach than correcting, according to Anthropic's April 15, 2026 session management guide. In its example, Claude reads five files and tries an approach that doesn't work. The instinct may be to type "that didn't work, try X instead." The better move may be to rewind to just after the file reads and re-prompt with what was learned: "Don't use approach A, the foo module doesn't expose that—go straight to B."